**Does calling `StreamStreaming` in C# subscribe me to a Claude Managed Agents session right away?**

*I assumed the call itself opens the connection, so I store its return value, post my message, and begin iterating afterwards.*

No. The plain `StreamStreaming` method in the C# SDK doesn't connect until you start reading from it. That matters because a Managed Agents event stream carries only events that happen after it is connected, so with your ordering the connection opens after the message has already gone out. Go through `WithRawResponse` instead, await it, and only then send your first event:

```csharp
var events = client.Beta.Sessions.Events;
using var stream = await events.WithRawResponse.StreamStreaming(session.ID);
// Send events only after this line.
```

These methods sit under `client.Beta` and add their beta header themselves.